**Permanently removing a memory store from any language**

Getting rid of a whole Claude Managed Agents memory store (beta), memories and versions included, takes one irreversible call whose name depends on the client. From a terminal, the CLI command is `ant beta:memory-stores delete`. Rust code calls `client.beta().memory_stores().delete()`, and Java code calls `client.beta().memoryStores().delete()`. PHP uses arrows, as in `$client->beta->memoryStores->delete()`. Go and C# share the capitalized `client.Beta.MemoryStores.Delete()`. TypeScript writes `client.beta.memoryStores.delete()` in camelCase, whereas Python and Ruby write `client.beta.memory_stores.delete()` with an underscore.